**Required leaf fields in sorted order**

Required fields are the 11 top-level keys present in every version `0x01` or `0x02` leaf, the entry that the Access Transparency transparency log (beta) stores for one event. Sorted as canonical JSON demands, they are:

```text
accessed_at, accessor_department, actor, created_at, id,
organization_id, organization_uuid, reason_code,
resource_details, type, workspace_id
```

None of them can be dropped. If the Compliance API's Activity Feed leaves one out of an event or serves it as `null`, the leaf records `null` for that key. An empty string is a different value from `null` and is not interchangeable with it.